A firm that works in one legal domain has its own idea of what a good document summary looks like. One advanced way to bring Claude closer to that idea is to curate examples that reflect it and retrain the model on them, so that its weights and parameters shift toward the firm's requirements. This retraining on a custom dataset is called fine-tuning, and Amazon Bedrock is currently the one route to it for Claude.